**Claude Code self-hosted environments**

Self-hosted environments run Claude Code cloud sessions on your organization's infrastructure. The setup is to deploy runners, which is available on Team and Enterprise plans. After that, work is triggered by starting a cloud session and picking your organization's environment. Self-hosted environments are best for cloud sessions that must run inside your network, whereas a cloud session by default executes on Anthropic-managed cloud infrastructure.